**Rule naming in tres-erp-rule-suggestions**

tres-erp-rule-suggestions, the ERP rule mapping skill in the TRES Finance plugin, states that rule names must be unique per integration. Claude is told to check `existing_rules.txt`, the file listing the organization's current rules, and to follow any naming convention found there. Common patterns are by wallet number (`"21"`, `"56 (VERSE)"`, `"54 - BS"`), by purpose (`"Swap Clearing"`, `"Gas Fees"`, `"Staking Rewards"`) and by asset (`"ETH Inventory"`, `"BTC Main Ledger"`). With no existing convention, descriptive names are used.